**Q: I'm forking the Linear × Claude Managed Agents bridge quickstart and plan to rotate `LINEAR_CLIENT_SECRET`. I assume runs in flight will lose their replies? Anything else I shouldn't break?**

Your assumption holds. The key for `linear_route_sig`, the HMAC that proves the bridge started a session, is derived from `LINEAR_CLIENT_SECRET`. Rotating it invalidates the signatures of sessions still running, and their replies are dropped with a log line.

For forks, the quickstart's `skill.md` in `managed-agents/linear` gives two ordering rules. Keep the signature verify call between the metadata read and the first Linear call, so nothing reaches Linear unverified. Keep the delete of the signature after the delivery.